**The Three Claude Model Families**

Anthropic's Claude comes in three model families: Claude Opus, Claude Sonnet and Claude Haiku. Each family is tuned for a different priority, and what separates them is the way they weigh three things against one another: intelligence, speed and cost.

The families do not differ in the basic kinds of work they accept. Text generation, coding and image analysis belong to Claude's core capabilities, and Opus, Sonnet and Haiku all have them. A developer therefore does not pick a family because only one of them can write code or examine an image. The choice turns on how demanding the work is, how quickly the answer must arrive and how much the application can spend.

**Claude Opus** stands at the intelligence end of the range. It provides the highest level of intelligence that Claude offers and is meant for complex scenarios that call for sophisticated reasoning and planning. The price of that capability is a higher cost and moderate latency, latency being the wait between sending a request and receiving the response.

**Claude Haiku** stands at the speed end. No Claude model is faster, and it was built for applications in which response time is critical. Its design favors speed and cost efficiency over maximum intelligence.

**Claude Sonnet** occupies the middle. It combines intelligence, speed and reasonable cost in proportions that suit most practical applications.

| Family | Optimized for | Note |
|---|---|---|
| Claude Opus | Highest intelligence | Moderate latency, higher cost |
| Claude Sonnet | Balance of intelligence, speed and cost | Fits most practical applications |
| Claude Haiku | Speed and cost efficiency | Not tuned for maximum intelligence |